A replacement user profile on Claude Platform needs its own zero data retention (ZDR) eligibility mark before it goes into use. Mark the new profile first, by setting `efs_edc_20261119` in its `policy_attestations` with the `platform-efs-attestation-2026-11-05` beta, and only then start sending its ID on the end customer's requests. Replacement should be rare. An end customer's profile shouldn't change, and where a change is needed, the limit is one in any 30-day period.